**Q: Since porting my Python script from Text Completions to `client.messages.create()`, I see `stop_reason` come back as `"end_turn"`. My code doesn't know that value. Did something go wrong?**

Nothing went wrong. In the Messages API, `"end_turn"` is the new `stop_reason` value for a normal completion, so code ported from Text Completions in the `anthropic` Python SDK needs a branch for it. The two values that you already handle, `"stop_sequence"` and `"max_tokens"`, carry over with the same spelling.

```python
if message.stop_reason == "end_turn":
    ...  # normal completion, new with Messages
elif message.stop_reason == "stop_sequence":
    ...  # carried over
elif message.stop_reason == "max_tokens":
    ...  # carried over
```